An independent wealth planner keeps client holdings with a custodian, tracks portfolios on one platform, stores contact notes in a customer database, and builds retirement projections in yet another tool. She would like an assistant that can reach those systems instead of working from whatever she pastes in.

Claude for Financial Advisors is built for this. It lets financial advisors connect Claude to the custodians, portfolio platforms, CRMs (customer relationship management systems), and planning tools they depend on. It also comes with skills tailored to the daily work of a financial advisor.

So the offering has two parts that apply to her practice. The connections link Claude to the four kinds of systems she already uses, and the skills are shaped around the work an advisor does each day.